**Reference sheet: named tools of the Automox MCP server**

The Automox plugin in the Claude marketplace is an MCP (Model Context Protocol) server whose tools fall into 18 domains. Those domains include devices, policies, patches, groups, webhooks, worklets, vulnerability sync, audit, reports and Splashtop remote control. The 24 tool names below are a portion of the server's tools, sorted here into three families by subject.

**Policies and patches (8 tools)**

- `apply_policy_changes`
- `clone_policy`
- `delete_policy`
- `create_policy_window`
- `check_window_active`
- `assign_policies_to_saved_search`
- `decide_patch_approval`
- `apply_remediation_actions`

**Devices, groups and searches (7 tools)**

- `advanced_device_search`
- `batch_update_devices`
- `delete_device`
- `create_server_group`
- `check_group_exclusion_status`
- `create_saved_search`
- `create_zone`

**Audit, data, integrations and keys (9 tools)**

- `audit_events_ocsf`
- `audit_trail_user_activity`
- `create_data_extract`
- `create_webhook`
- `create_global_api_key`
- `delete_global_api_key`
- `create_user_api_key`
- `delete_action_set`
- `delete_action_sets_bulk`

Most of these names begin with a verb, which helps in remembering them. Eight start with `create_`, five with `delete_`, and two each with `apply_`, `check_` and `audit_`.

A few names pair up across or within the families. Saved searches appear twice, once in `create_saved_search` and again in `assign_policies_to_saved_search`. Global API keys have both a create tool and a delete tool. Action sets have two deletion tools, the singular `delete_action_set` and the bulk `delete_action_sets_bulk`. The two status checks concern different things: `check_window_active` names a window, while `check_group_exclusion_status` names a group's exclusion status.